The cutting order for combinations in a measured latency search on a Claude API workload applies when the measuring budget can't cover them all. Changes go first. The ones retained have the largest measured effects or moved the second wait, a wait tracked besides the chosen one. Configurations (model, effort and thinking together) go next, and the best for each of the two results is retained. Those results are the best at no more than today's cost and the best within the cost limit.